The administrator at a physical therapy group is getting worried messages. Developers have heard that the organization is switching from its older health-data setup for Claude to the newer one that includes cloud work, and they fear their saved sessions will be wiped on the day of the switch.

He can reassure them, with one caveat. Moving a Claude Enterprise organization from the earlier (local mode) HIPAA configuration to the unified HIPAA configuration doesn't delete local work. The cleanup that already runs on developers' computers continues, however. With a HIPAA configuration applied, computers can permanently delete work idle for 30 days, or for the cleanup period that's set, including Code tab sessions, Cowork (local mode) tasks, and Claude Code transcripts and prompt history. Anything worth keeping past that period still needs a backup.